Bulbul Gupta, CEO and President of Pacific Community Ventures (PCV), said in June 2026 that community development financial institutions (CDFIs) were intentionally created as an industry about 35 years earlier. Their purpose was to meet low- and moderate-income entrepreneurs and communities that banks have historically excluded or don't write small enough checks to reach. Bringing in a financial model based on what traditional finance considers successful, she said, would disrupt the whole point of the field. PCV instead trains a model on its own inclusive lending data.